The "clock-start rule" in the dsar-response skill of Anthropic's claude-for-legal privacy-legal plugin says that the response clock for a Data Subject Access Request (DSAR) starts on receipt of the request, not on completion of identity verification, unless the applicable regime says otherwise. The clock is not to be tacitly tolled (paused) on verification, and a different trigger must be cited rather than assumed. In line with this, the skill's acknowledgment template tells a requester asked to verify identity: "This does not pause our deadline; we continue to work in parallel."